**How to write an upload target for a Claude connector**

An upload target tells Claude where a user's file should go. It is part of the experimental MCP extension `io.modelcontextprotocol/files`, which Claude uses with connectors added from the Connectors Directory. Expect breaking changes. Your server returns targets in answer to Claude's first `tools/call`, under `uploads`:

```json
{
  "fileId": "file-1",
  "url": "https://upload.example.com/u/01JD3V7K2M?sig=...",
  "headers": { "Content-Type": "application/pdf", "If-None-Match": "*" },
  "credentials": "omit"
}
```

1. Copy the file's `id` from the call's arguments into `fileId`.
2. Choose the method. With no `method`, Claude uses `PUT`. Set `method` to `"POST"` if you need that instead.
3. Choose the content type. If your MCP server receives the bytes itself, list `Content-Type: application/octet-stream`, which keeps its JSON parser away from the body.
4. If your storage takes nothing but `multipart/form-data`, add the extension's `form` field, set `method` to `"POST"`, and list no `Content-Type`. The form's fields can then hold the authorization and the staging place instead of the URL.
5. If the URL's signature can cover headers, sign `Content-Length` and a write-once condition that your storage enforces, such as `If-None-Match: *`. Sign them as headers, not in the query. List the condition in `headers` and omit `Content-Length`, since Claude sets it to the file's `size` when there is no `form`.
6. Keep the URL valid for at least 20 minutes after you return it, or 75 minutes when you return several targets. A large file can arrive that late.

Anthropic's servers then send each file to its target at most once, with a `Content-Length` and the headers that you listed. Without `form`, the request body is the file.